If only the words of a streamed Claude API reply matter, Ruby code does not have to inspect individual events. A helper in the Anthropic Ruby SDK passes just the text pieces to a block. That helper is `text`, called on the stream from `client.messages.stream` and looped over with `.each`:

```ruby
stream.text.each { |text| print(text) }
```

Run this loop while the stream is still unread. After something else has consumed the stream, the block is never called, because there is nothing left for `stream.text` to yield.